**`budget_reached` when spend can no longer be measured**

`budget_reached` can be the `stop_reason` of a Claude Managed Agents (beta) session whose usage came to include a model with no list price. The session budget, a dollar cap measured at public list rates, cannot track spend from that point, so raising or otherwise changing it is rejected. Removing it resumes the session, shown here in Python:

```python
unbudgeted_session = client.beta.sessions.update(session.id, budget=None)
```

Removal is one-way: the session cannot be given a budget again.